A laundromat chain's developer scripts his setup as raw HTTP requests: first create persistent notes about machine faults, then start the maintenance agent with those notes attached. To be safe he sends every beta header he knows on both requests, and the first one comes back with a 400.

In Claude Managed Agents, the persistent notes are a memory store (public beta), and the two requests belong to different betas. Creating the store is a memory store request, which takes `agent-memory-2026-07-22`. Adding `managed-agents-2026-04-01` alongside it is what triggers the 400. Attaching the store happens through the `resources[]` of a session, so it counts as a session call and uses `managed-agents-2026-04-01`.

The repair is to set headers per request and drop `managed-agents-2026-04-01` from the store call. With the Python SDK, `client.beta.memory_stores.*` calls get `agent-memory-2026-07-22` automatically.